A Claude Consumption Unit (CCU) is the unit in which Claude Platform on AWS denominates usage. Billing runs through AWS Marketplace: usage is metered every hour and invoiced each month in arrears, as part of your AWS bill. CCUs do not work like prepaid credits. You hold no CCU balance, and you make no CCU commitment.